Minutes rather than hours is the target for one full pass of an eval over a Claude app, since developers can realistically iterate on results only when they come back quickly. The eval runner, the script that sends each test case through the app, gets there by executing cases concurrently while bounding the number of in-flight requests near the account's rate limit. In Python, something like `asyncio.Semaphore` supplies that bound.